Someone may already have copied a credential that was stored in a Claude for M365 user's extension attribute, so erasing the attribute is not enough; the credential must also be reissued at its origin. Do that last. Begin by moving users to a bootstrap endpoint or to Microsoft Entra token authentication and verifying their connections, then empty the attribute, and only then replace the credential. Connected users receive a fresh `gateway_token` from a bootstrap endpoint. The value written to clear the attribute is a JSON `null`.